Many projects need dependencies installed, a database set up or some other initialization before work can begin. When Claude Code runs remotely in a cloud session, Claude handles that preparation by executing whatever commands the user has defined for it in the repository's configuration. These setup commands run while the environment is being prepared, and Claude begins the task once the environment is ready.